A release script for Claude Enterprise plugins needs separate branches for an unfinished content scan and a blocking one. When the scan blocks a version from being served, the Plugins API answers 400 with `scan_failed`, and the script can pick a different version as one option. When `content_scan` still shows `processing`, the same request is worth repeating after the scan ends; that condition is reported as 409 `scan_pending`.